**Q: Once cost-optimize has figured out where my Claude API tokens are going, what happens next? And do I need an eval for it to be useful?**

After profiling spend, the /claude-api cost-optimize command in Claude Code ranks the available savings. It starts with prompt caching, trimming what each request carries (which includes a prompt-audit, the check for prompting anti-patterns), bounding output, and batching unattended work. None of that depends on an evaluation. Supplying one extends the audit: cost-optimize then also computes cost and performance across effort levels and model choices, so you can see how the savings trade off with performance.